**Q: We picked a supervision model when setting up Claude for Law School Clinics and now want another. I assume we can edit it somewhere, and that an update won't wipe the change?**

Both assumptions hold. The supervision model in the Claude for Law School Clinics plugin, from Anthropic's claude-for-legal repository, is the review approach the professor chooses during the cold-start interview: a formal review queue, configurable flags, or lighter-touch. It can be changed later by editing this file:

```
~/.claude/plugins/config/claude-for-legal/legal-clinic/CLAUDE.md
```

That path is version-independent, so the configuration stored there survives plugin updates.